The caption under each photo in a pet adoption listing tool shows brackets and braces instead of a sentence. The developer sent Claude a plain string and pasted the reply's `content` field straight into the page, expecting a string in return.

The Messages API treats the two directions differently. In a request, a message's `content` can be a string or an array of blocks, so both of these forms are valid:

```json
{"role": "user", "content": "Write a caption for a shy tabby."}
```

```json
{"role": "user", "content": [{"type": "text", "text": "Write a caption for a shy tabby."}]}
```

A response has an array of blocks in `content`, whichever form the request used:

```json
"content": [{"type": "text", "text": "Hello!"}]
```

To fix the caption, the code goes through the array, picks blocks whose `type` is `"text"`, and displays their `text` values.